Hiro leads a design studio. He sees that one ticket in the team's tracker was updated by "Claude," while an event that Claude added to a designer's calendar was created under the designer's own name. He wonders whether something is misconfigured.

Both results are expected. In a channel with Claude Tag, Claude works with one of two kinds of access. The first is the team's connections, the tools linked to the channel by whoever manages Claude Tag. In those, Claude has its own account and acts as itself, so the team can see who did what. The second is a person's personal connectors, which that person set up in their own Claude account and which Claude can use in a channel where this is available to the organization. In those, Claude acts under that person's name and only for that person.